**Q: When a browser tool call shows up in the Claude beta Messages API, is there any way to tell whether the model made it itself or something else did it for the model?**

Look at the `caller` field of the tool use block. Its type is `BetaToolUseCaller`, and it indicates which party invoked the tool call: the model directly, or a server tool acting on the model's behalf. The field appears on browser tool use blocks such as `BetaBrowserCloseTabToolUseBlock` (for `close_tab`) and `BetaBrowserDoubleClickToolUseBlock` (for `double_click`), next to `type`, `id`, `input`, `name` and `toolset_name`. Because `caller` is optional, a block may arrive without it.